**An opening slide that talks about the client**

Nadia manages bids for a fleet maintenance company. The proposal deck that Claude drafted for a city transit agency opens with a summary that is accurate but centered on her own company. She wants the agency's staff to recognize their own concerns right away.

A follow-up prompt in Claude can reframe the executive summary around the client. The agency's request for proposal (RFP) already names what it cares about, so Nadia asks Claude to borrow that language, lead with the challenges recorded in her discovery notes, and stay within a bullet limit:

```
Rewrite the executive summary to lead with the three challenges from the discovery notes, then show how we address each one. Use the same terms their RFP uses for their goals, and keep it to four bullet points.
```

She sends this in the conversation where the deck was built.